**A reflex key that interrupts the work**

Years of modal text editors left Ilse with a habit of tapping `Esc` constantly. In VS Code's Claude chat panel, that tap halts Claude in the middle of a task, and she has interrupted several long refactors by accident.

The behavior belongs to `claudeCode.escapeStopsClaude` in the Claude Code VS Code extension. At its default of `true`, `Esc` stops Claude mid-turn. The setting is available on extension v2.1.330 or later.

Ilse searches VS Code's settings for `claudeCode.escapeStopsClaude` and turns it off. After that, she clicks **Stop** when she really wants to halt a turn. The key keeps its other jobs, though: `Esc` still closes menus, and it still declines permission requests and questions. A stray tap while Claude is asking for approval will therefore decline the request even with the setting off.